**Threat model entry: delivering a Claude sign-in result to an installed app**

**Scope.** This entry covers a desktop music-tagging app that offers signing in with Claude, a Beta Service that might not be suitable for production use and whose behavior can change. The same reasoning applies to mobile and CLI apps.

**Protocol.** Sign-ins use Claude Platform OAuth. Anthropic acts as the OpenID provider in an OpenID Connect (OIDC) authorization code flow, and each flow uses Proof Key for Code Exchange (PKCE). The outcome is a signed ID token that describes the user.

**Asset: the user's Claude credentials.** These never reach us, so our systems hold no copy to lose. The user signs in to Claude and then sees Claude's approval page, which carries our app's name and our request.

**Asset: the user's details.** We receive an identifier for the account. Email address and name arrive only if we requested them and the user approved. The browser returns to our server after that approval.

**Threat: another person signs in as our user.** The first design had the desktop app open a browser, then ask our back end every two seconds whether the sign-in had finished and collect the result from the reply. That design is rejected. When a desktop, mobile or CLI app is waiting for a sign-in's result, it must not obtain that result from the developer's back end, because someone else could sign in as the user.

**Note on the rule's breadth.** Polling is one example of the unsafe pattern. The rule concerns where the waiting app gets the result, so swapping the polling loop for another kind of call to our back end would leave the threat open.